**Quality-upgrade words in QuickDesign UGC edits**

"Photo-realistic", "studio quality" and "8K" are what the QuickDesign UGC video pipeline calls quality-upgrade words. The pipeline, part of the quickdesign plugin in anthropics/claude-plugins-community, says to strip them from nano-banana-2 edit prompts because they trigger regeneration of the image. For UGC work, meaning talking-avatar promo videos, it names a different anchor as the right one: "match the lighting and grain of @Image1". In that phrase, `@Image1` is the label for the reference image being edited.